**Q: New to this. What kinds of FreshBooks records can Claude list out through the connector?**

Eight list tools sit in the `accounting` group of the FreshBooks connector for Claude:

```
accounting__list_clients
accounting__list_credits_for_client
accounting__list_estimates
accounting__list_expenses
accounting__list_invoices
accounting__list_item_and_services
accounting__list_payments
accounting__list_recurring_templates
```

Going by those names, they cover clients, credits for a client, estimates, expenses, invoices, items and services, payments and recurring templates. Note the exact spelling of `accounting__list_item_and_services`, where "item" is singular. The connector lets you ask about your business finances in plain language, and it is read-only, so it answers from your FreshBooks account without making changes.